Looking for a type field to fill in, the author of a Go build-cleanup agent can't see how to say which kind of tool an entry in a Claude API request's `Tools` list is. The struct offers only a row of similar-looking fields.

That struct is a union, a value that takes one of several forms. The Anthropic Go SDK represents a request union as a struct with one `Of`-prefixed field per variant. Setting a field picks the variant:

```go
tool := anthropic.ToolUnionParam{
	OfBashTool20250124: &anthropic.ToolBash20250124Param{
		Type: "bash_20250124",
		Name: "bash",
	},
}
```

The pattern is the same for an example union with `OfCat` and `OfDog` fields:

```go
animal := AnimalUnionParam{OfCat: &Cat{Name: "Whiskers"}}
```

Only one variant field can be non-zero, and that field is the one the SDK serializes. `param.IsOmitted()` checks whether a given variant field is set.